# Worked example: from failing tests to a pull request in Claude Code

A developer finds the tests in `auth_test.go` failing and works through the problem with Claude Code, Anthropic's coding agent. Each request follows a prompt template from the Claude Code communications kit, with the bracketed placeholders filled in.

**Fixing the failure.** The bug-fix template is "the tests in [file] are failing — figure out why and fix it." The developer types:

> the tests in auth_test.go are failing — figure out why and fix it

Had the starting point been a crash, the developer would have supplied the trace with the debugging template: "here's the stack trace — find the root cause, don't just paper over it."

**Adding coverage.** The template for writing tests names both a file and a scenario: "write tests for [file] that cover the edge cases around [scenario]." Filled in, it reads:

> write tests for auth.go that cover the edge cases around expired sessions

**Checking before the commit.** Claude Code can review uncommitted changes, the working diff, on request:

> look at my working diff and tell me what looks risky

The developer also reads the diff personally, because Claude can be confidently wrong.

**The one-request version.** For a later off-by-one error, the developer skips the separate steps. Claude Code can take an issue through to a pull request (PR) in a single request, using the template "fix [issue], write a conventional commit, and open a PR with a summary":

> fix the off-by-one, write a conventional commit, and open a PR with a summary